What goes into the assistant turn of the history: the words shown to the user, or everything the response contained? With compaction enabled on the Claude API, the answer is everything. Compaction is the beta feature that summarizes earlier context on the server for Fable / Mythos 5/5.1/5.2, Opus 4.6+ and Sonnet 4.6+. TypeScript code stores the full array:

```typescript
messages.push({ role: "assistant", content: response.content });
```

A text-only history would drop the part that later requests have to pass back, which is the `compaction` block.